To stop `Error: claude native binary not installed.` from returning after future Claude Code updates, take npm out of the update path. The error appears on npm 12 because that version skips, unless its config allows it, the postinstall step that puts Claude Code's binary in place. Updates that never go through npm can't hit that skip. Getting there takes two steps: set Claude Code up with its native installer first, and afterwards remove the `@anthropic-ai/claude-code` npm package.